A junior developer at a design agency, Tomás, has an ordinary Zoom account on the company plan and has been asked to build a chat bot. He is neither the account owner nor an admin, and he wants to know whether he is allowed to start.

The Team Chat environment setup guide in the Zoom plugin, part of Anthropic's knowledge-work-plugins repository, lists two prerequisites for building a Zoom Team Chat app. One is a Zoom account. The other is account owner or admin privileges, or the "Zoom for developers" role.

Since Tomás lacks owner and admin privileges, he asks his admin to enable that role. The setting is under **User Management** → **Roles** → **Role Settings** → **Advanced features**, where the admin checks both **View** and **Edit** for **Zoom for developers**. With the role enabled, Tomás meets the prerequisites.